A support assistant for industrial equipment sends a long product manual with each question and caches that part of the prompt. Its developer wrote custom code that resends a declined question to a second Claude model, then started to worry about paying to cache the same manual again.

On Claude Platform, the relevant feature is fallback credit. A declined request comes back from the Messages API with `stop_reason: "refusal"`, and retrying it on another Claude model usually produces a response. When the developer builds that retry personally, fallback credit can prevent paying the prompt-cache cost twice.

This assistant fits the case: the retry is home-made, and the cached manual is part of both attempts. Before counting on the saving, the developer should confirm that fallback credit works in the app's setup and that the chosen fallback approach is supported by its platform and model.